**The agent already has my MCP tools declared. Why would the worker list them again?**

The two listings do different jobs. When you wrap an MCP server as custom tools in Claude Managed Agents (beta), the declaration script lists the tools to describe them on the agent. The self-hosted worker lists them to build the runnable versions that it serves. Both connect to the same MCP server, and in Python both make the same two calls on an MCP `ClientSession`:

```python
await mcp_session.initialize()
listed = await mcp_session.list_tools()
```

Pagination has to match on both sides. If the server splits its tool list into pages, declare the tools from every page, and have the worker list those same pages.